# Decision Guide: Choosing a Video Render Mode in the Zoom Meeting SDK for Windows

In Custom UI mode, where an app hosts the meeting in its own window, the Zoom Meeting SDK for Windows still handles 100% of video drawing. The app has no `WM_PAINT` work, GDI calls or `BitBlt` to write for video. It can, however, choose which backend the SDK draws with, through `InitParam.renderOpts.videoRenderMode`:

```cpp
enum ZoomSDKVideoRenderMode {
    ZoomSDKVideoRenderMode_None = 0,       // Auto (default)
    ZoomSDKVideoRenderMode_Auto,
    ZoomSDKVideoRenderMode_D3D11EnableFLIP, // D3D11 with DXGI flip model (best)
    ZoomSDKVideoRenderMode_D3D11,           // D3D11 standard
    ZoomSDKVideoRenderMode_D3D9,            // D3D9 fallback
    ZoomSDKVideoRenderMode_GDI,             // GDI software fallback (VMs)
};
```

The backends rank D3D11 FLIP > D3D11 > D3D9 > GDI.

- **To keep the default**, use `ZoomSDKVideoRenderMode_None`, value 0, which means auto. `ZoomSDKVideoRenderMode_Auto` is also available.
- **For the top-ranked backend**, use `ZoomSDKVideoRenderMode_D3D11EnableFLIP`. The FLIP model uses `DXGI_SWAP_EFFECT_FLIP_SEQUENTIAL`, which needs a dedicated child HWND (window handle).
- **For standard Direct3D 11**, use `ZoomSDKVideoRenderMode_D3D11`.
- **As a fallback**, `ZoomSDKVideoRenderMode_D3D9` sits below both D3D11 modes.
- **On virtual machines**, `ZoomSDKVideoRenderMode_GDI` is the software fallback, ranked last.

The FLIP model also bears on window movement. The method `virtual SDKError HandleWindowsMoveMsg() = 0;`, which makes the SDK re-present after a move, is declared only on `ICustomizedShareRender`, the screen share interface. `ICustomizedVideoContainer` has no such method. The Zoom plugin for Claude suggests the video container likely deals with moves internally or relies on the FLIP model, which doesn't suffer from the problem.